An event planner on Claude Pro is busy only in summer and wants to buy a large balance of extra usage now to draw on later. She asks whether the balance has a shelf life.

That balance consists of usage credits, which cover pay-as-you-go usage beyond the included limits of the Pro, Max, and Ultra plans, and the purchase date decides the answer. Generally, credits purchased on or after December 7, 2026 expire 12 months after purchase, and unused ones are then removed from the balance. Credits purchased before December 7, 2026 don't expire. Expiration dates differ in certain jurisdictions, as set out in Anthropic's Consumer Credit Terms. She can see her own dates on the Usage page in Settings, and Anthropic emails her before purchased credits expire.